A cloud administrator at a logistics company is told that developers should reach Claude through the company's AWS setup. Looking at the options, he finds three Amazon-related routes and needs to know how to point Claude Code at the right one.

Claude Code picks the provider through an environment variable, and each route has its own:

| Route | Variable |
|---|---|
| Amazon Bedrock | `CLAUDE_CODE_USE_BEDROCK` |
| Amazon Bedrock Mantle endpoint | `CLAUDE_CODE_USE_MANTLE` |
| Claude Platform on AWS | `CLAUDE_CODE_USE_ANTHROPIC_AWS` |

His company uses Claude Platform on AWS, so `CLAUDE_CODE_USE_ANTHROPIC_AWS` is the match, and the two Bedrock variables name different routes. A variable set in a shell lasts for that terminal session. Placed under the `env` key of a `settings.json` file, it applies every time `claude` runs.